**Which same-named agent, workflow or output style Claude Code uses**

Distance from the working directory settles a tie in Claude Code. If two agents, two workflows or two output styles share a name, the nearest definition is the one used. Saving a project-scope workflow follows similar logic and goes to whichever existing `.claude/workflows/` is nearest. Both behaviors were introduced on June 15, 2026, in version 2.1.178, for nested `.claude/` directories.